A knitting-pattern marketplace copies its agent's saved stitch notes to a backup folder every evening, because nobody knows yet which files the agent tends to throw away.

The self-hosted worker for Claude Managed Agents (beta) can keep removals away from the memory store, Anthropic's stored copy of those notes. `EnvironmentWorker` has a delete-propagation option, `memorySyncDeletions` in TypeScript (`memory_sync_deletions` in Python, `MemorySyncDeletions` in Go), and two of its values delete nothing. `"disabled"` never deletes from the store. `"log_only"` performs the same checks as the default, `"enabled"`, but only logs what it would have deleted.

Because this team wants to learn the agent's habits, `"log_only"` fits: it is the value for auditing before trusting `"enabled"`.

```typescript
new EnvironmentWorker({
  client,
  environmentId,
  environmentKey,
  workdir: "/workspace",
  memorySyncDeletions: "log_only",
});
```

If the logged deletes look right, the team can switch to `"enabled"`.